# Catching deletions from both shells on Windows

On Windows, a deletion in Claude Code may come through the Bash tool as `rm` or through the PowerShell tool as `Remove-Item`. A `PreToolUse` hook group takes in both tools with a combined matcher, and then lists two handlers that launch the same script under different conditions:

```json
"matcher": "Bash|PowerShell"
```

```json
"if": "Bash(rm *)"
```

```json
"if": "PowerShell(Remove-Item *)"
```

The duplication is required because each handler's narrowing condition, the `if` rule, can name only one tool.